**Two quiet ways a conversation's history changes**

"We never touch past messages," says the developer of a garden-planning assistant, yet resumed chats on Claude Sonnet 5.6 fail with a "bound to a different conversation" 400 error. Two details matter: the storage layer skips thinking blocks that have no text, and the assistant's MCP server gained a tool last week.

Either one can cause the error. When a thinking block goes back to the Messages API, the API checks that the system prompt, tools, and messages before it are unchanged. Leaving an empty thinking block out of the history can fail that check, and so can a change in an MCP server's tool list. Claude Sonnet 5.6 returns the 400 error by default on a failure.

Empty thinking blocks should therefore be stored and sent back. A migration fix that changes the tools should be applied in new conversations.